**Need to tag incoming Managed Agents session webhooks by organization and workspace. Extra lookup required?**

No lookup is needed for that. The `data` object of a Claude Managed Agents session webhook already says where the session belongs, through `organization_id` and `workspace_id`. They sit next to `session_id` and the event's `type`:

```json
"data": {
  "type": "session.status_idled",
  "id": "session_01XYZ...",
  "session_id": "session_01XYZ...",
  "organization_id": "8a3d2f1e-...",
  "workspace_id": "c7b0e4d9-..."
}
```

Read those two fields from the verified payload and use them as your tags. Ignore the nested `id`, which is deprecated in favor of `session_id`. The payload is limited to the event type and IDs, so the session's current state still takes a fetch.